**Q: I want a pipeline step that runs Claude Code's cloud review and captures the output. Nobody is sitting at a prompt in CI, so what do I call?**

Use the `claude ultrareview` subcommand:

```bash
claude ultrareview
```

It is meant for scripts and CI jobs. The subcommand runs ultrareview, the deeper cloud review that you'd start interactively with `/code-review ultra`, waits until the findings are ready, and prints them to stdout, where your job can capture them.

The usual limits still matter. Ultrareview needs authentication with a claude.ai account, among other requirements. It can't run for organizations with Zero Data Retention, the HIPAA configuration applied to Claude Code and Cowork, or customer-managed encryption keys (CMEK), and it isn't available on Amazon Bedrock, Google Cloud's Agent Platform, or Microsoft Foundry.